An operations head at a small software firm is tired of answers that only one colleague knows, or that are buried in old chat threads. He asks how other startups use AI inside the company, not just in their products.

Notability, the note-taking app maker, uses Claude Code and Claude Enterprise internally, separately from its student-facing Notability Learn feature. The team applies them to shipping projects faster, creating advanced UX flows, and building internal dashboards that measure the impact of a campaign or release.

Chief Product Officer Marc Provost described the change in how knowledge is kept: "What used to live in one person's head or a buried Slack thread now lives in one place that Claude reads and writes as naturally as we do."